A request to `POST /v1/organizations/spend_limits` names one Claude Enterprise member in `scope` and that member's limit in `amount`. The scope has the form `{"type": "user", "user_id": "user_..."}`, and `"user"` is the only type this Spend Limits API endpoint accepts. The amount is a string in minor currency units, so `"75000"` means $750.00 in USD. It requires an Enterprise Admin API key with `write:spend_limits`. The Python SDK equivalent is:

```python
import anthropic

client = anthropic.Anthropic()

spend_limit = client.beta.organization.spend_limits.set(
    scope={"type": "user", "user_id": "user_01AbCdEfGh"}, amount="75000"
)
```